Sonnet, the larger Claude model, becomes worth considering for support ticket routing under any of three conditions. The first is a classification problem that requires deep subject matter expertise. The second is a large volume of intent categories, meaning the labels that a ticket can receive. The third is classification that takes complex reasoning. Outside those cases, Claude Haiku 5.5 (`claude-haiku-5-5`) suits the job as the fastest and most cost-effective current model. The move to Sonnet is a choice a team may make, not a requirement.